A flower wholesaler's agent is waiting for permission to book a refrigerated truck when the operations lead switches that ability off. The developer expects the whole job to halt, and marks the session as dormant.

Claude Managed Agents (beta) with async tools handles it more narrowly. On the primary thread, updating the agent's tools to remove the tool of a call that waits on you closes only that call. The script that made the call gets the error and continues. As a result, the session can go `running` with no event from you, and the app should keep following its status.

The close isn't always immediate. It can wait until the thread next runs, such as after your next `user.message`. If a dispatcher sends a confirmation for the truck booking in the meantime, it doesn't allow the call.